The claude-md-improver skill, part of the CLAUDE.md Management plugin in the Claude marketplace, produces two things once it has evaluated the CLAUDE.md files in a repository. First comes a detailed quality report that includes scores and grades. After the report, the skill proposes targeted additions, which it bases on the gaps it discovered in the files.